**Timing of `disable_parallel_tool_use`**

`disable_parallel_tool_use` is the Claude API setting for turning off parallel tool calls. It has to be set on the request that returns `tool_use`, meaning the request whose response contains Claude's tool calls. Setting it on a later request has no effect on tool calls that were made earlier. If the setting seems to be ignored, the likely cause is that it was applied too late in the conversation.